The macOS Architecture Concept page belongs to the Video SDK skill of the partner-built Zoom plugin, a Claude plugin in Anthropic's knowledge-work-plugins GitHub repository. It describes a Zoom Video SDK macOS app in which the AppKit/SwiftUI views talk to a component called the Session Coordinator. That coordinator has two outbound calls: one to the Zoom Video SDK for macOS and one to a Token API. The page's Mermaid flowchart writes these links as follows:

```
UI[AppKit/SwiftUI Views] --> Coord[Session Coordinator]
Coord --> SDK[Zoom Video SDK macOS]
Coord --> TokenAPI[Token API]
```